**How to check a subpoena-triage memo before relying on it**

The subpoena-triage skill in Anthropic's claude-for-legal litigation-legal plugin drafts a memo that marks its own weak points. The tag `[SME VERIFY]` flags an item that still needs confirmation by a reviewer. A reviewing lawyer can work through the memo in four passes.

**1. Begin with citations tagged `verify`.** Each citation carries a source tag showing where it came from, for example `[Westlaw]` or `[web search — verify]`. According to the memo template, `verify` tags carry higher fabrication risk, so those citations should be checked first.

**2. Check every other citation as well.** The template states that all rule references, cases, statutes and regulations in the memo are AI-generated and unverified. Run them through a legal research tool (Westlaw, CourtListener, Trellis, Descrybe or your firm's platform) for accuracy, good-law status and local variants. This matters most for objections, a motion to quash and correspondence with the issuing party. The template warns that fabricated or misquoted citations in filed documents have resulted in sanctions.

**3. Confirm the dates.** The deadlines come from the skill's Step 0 rule research. The response deadline, the objection deadline (cited to rule and pinpoint) and the meet-and-confer date, typically set before the objection deadline, are tagged `[SME VERIFY]`. Confirm the rule, the variant and the computation for this forum and subpoena type, since state variants and local rules differ. A production date is listed too.

**4. Make the privilege call.** The privilege section is a first-pass read, and the final call belongs to counsel. Both the attorney-client/work-product assessment and the line on other privileges (trade secret, HIPAA, state, common interest) carry `[SME VERIFY]`.